Turning on `allowManagedPermissionRulesOnly` doesn't restrict the tool pre-approvals of a plugin that a developer loads for one session with `--plugin-dir`. In Claude Code v2.1.284 or later, the `allowed-tools` field of session-only plugins sits outside that setting, apart from the Claude Desktop and `anthropic-skills` cases. An administrator who wants to close the `--plugin-dir` route blocks the flag itself with this managed setting:

```json
{
  "disableSideloadFlags": true
}
```